# Experiment log: placing the cache marker by hand or automatically in Ruby

**Question.** A script sends a long style manual and a short request to Claude Opus 5.6 with the Anthropic Ruby SDK. Where can the prompt cache marker, `cache_control`, be set, and how is the outcome checked?

**Measuring tool.** Two fields under `message.usage` verify cache hits on the Claude API, so a helper prints both after every call.

```ruby
def report(message)
  puts "created: #{message.usage.cache_creation_input_tokens}"
  puts "read:    #{message.usage.cache_read_input_tokens}"
end
```

**Variant A: automatic placement.** Here `cache_control:` is a top-level argument of `messages.create`, level with `model:` and `messages:`. It is auto-placed on the last cacheable block, so the script chooses no block.

```ruby
report client.messages.create(
  model: :"claude-opus-5-6",
  max_tokens: 16000,
  cache_control: { type: "ephemeral" },
  system_: [{ type: "text", text: manual }],
  messages: [{ role: "user", content: "List the rules on headings" }]
)
```

**Variant B: manual placement with a 1-hour TTL.** The marker sits inside the last block of the system prompt array. A `ttl` key set to `"1h"` requests the 1-hour time to live, and `type` stays `"ephemeral"`, exactly as in the plain marker.

```ruby
report client.messages.create(
  model: :"claude-opus-5-6",
  max_tokens: 16000,
  system_: [
    { type: "text", text: manual, cache_control: { type: "ephemeral", ttl: "1h" } }
  ],
  messages: [{ role: "user", content: "List the rules on headings" }]
)
```

**Procedure.** Run one variant twice in a row and compare the printed values of `cache_creation_input_tokens` and `cache_read_input_tokens` between the two runs, then repeat for the other variant.

**How to choose.** Variant A suits code that should not track which block comes last. Variant B suits code that needs to name the marked block itself.